A dashboard for reviewing conversations is on the to-do list of a developer at a printing company, whose internal job-estimating assistant runs on Claude Platform on AWS. Which stored data can the dashboard display?

Under Enterprise Frontier Safeguards (EFS, in beta), a workspace has two storage settings on the Claude Console's Data retention page, and only one carries readable material.

- **Safety Case and Transcript storage** sets where Anthropic sends Transcripts and Safety Cases, which are for your team to read.
- **Sealed Safety Data storage** sets where Anthropic sends prompts, responses and model reasoning, encrypted in Anthropic's format. Owning the bucket doesn't let your team read this data.

The dashboard should be planned around Transcripts and Safety Cases. The unreadable setting still has to be filled in: select your bucket under both before saving.